**Rerunning one test is not enough**

Suppose the tool call worked with the vault and failed without it as required, but the unknown-agent test did not log the expected refusal. After correcting the problem, rerunning that single test falls short. Let 5 minutes pass, start new sessions, and go through all the tests again from the first one, in order. This rule applies before agents depend on a workload authorization grant, the beta feature of self-hosted Claude Managed Agents that gets each agent an OAuth access token.